An escape-room franchise's developer is asked in a standup when the certificate for Claude's link to the booking server runs out. The admin page in claude.ai doesn't show it, and the connector lives in Kubernetes, installed with Helm and a setup token.

With the setup token or "Your own CA" option, a Claude Enterprise MCP tunnel's server certificate date is found in the install. On Helm, the certificate is `tls.crt` in the `mcp-tunnel` secret of the `mcp-tunnel` namespace. This command extracts it, decodes the base64, and prints the end date:

```bash
kubectl -n mcp-tunnel get secret mcp-tunnel -o jsonpath='{.data.tls\.crt}' | base64 -d |
  openssl x509 -noout -enddate
```

If the install was given another install name, that name replaces `mcp-tunnel` in the command. While renewal works, the date stays about 30 days away or more.